For a setup in which no allowed request may go out directly, the standalone proxy of Anthropic's Sandbox Runtime (srt) can send all of them through another `http://` or `https://` proxy, called the parent. A bearer token for the parent is kept in a regular file, and using one requires the parent to be `https://` or on loopback. `srt-proxy` takes the parent's address and the token file with these two flags:

```sh
--parent-proxy <url>
--parent-proxy-token-file <path>
```